`GetVideoPipe()->subscribe(...)` starts raw video capture for one user in the Zoom Video SDK for Linux. The Zoom plugin's Linux guide (anthropics/knowledge-work-plugins) passes it a resolution and an instance of a class derived from `IZoomVideoSDKRawDataPipeDelegate`, named `VideoEncoder` in its example:

```cpp
user->GetVideoPipe()->subscribe(ZoomVideoSDKResolution_720P, new VideoEncoder());
```

Once subscribed, the delegate's `onRawDataFrameReceived` method gets frames in YUV I420 format. Its `onRawDataStatusChanged` method gets a status of either `RawData_On` or `RawData_Off`.